**CRC port usage, client versions and chat metrics scopes**

`dashboard:read:crc_port_usage`, `dashboard:read:client_versions` and `dashboard:read:chat` are three granular OAuth scopes in the Dashboards table of the scopes reference in the partner-built Zoom plugin, kept in Anthropic's knowledge-work-plugins repository. The first belongs to Get CRC port usage, where CRC stands for Conference Room Connector. The second belongs to List the client versions, and the third to Get chat metrics. Each is listed in an `:admin` form and a `:master` form.